An agent with web access that was saved without complaint can still halt once a session starts using its web tool. Claude Managed Agents validates the web search and web fetch settings again on the tool's first initialization in the session, and a value that no longer passes stops the work. Nothing is attempted again automatically. The signs to look for are the session status `idle` together with an emitted `session.error`.